The `agent.thinking` event belongs to sessions in Claude Managed Agents and works as a progress signal. It carries no thinking text, so despite the name, code that handles it has no reasoning from Claude to print, log or store. A handler can treat its arrival as a sign of progress in the session, for instance by refreshing a status line in a console.